**Role naming patterns on an EFS bucket (Claude Platform)**

Role names tell you what a customer-owned bucket can accept under Enterprise Frontier Safeguards (EFS, in beta) on Claude Platform. These are the roles that give Anthropic access to the bucket.

| Role names | Transcripts and Safety Cases |
| --- | --- |
| Start with `anthropic-efs-<RoleDigest>-` | The bucket can receive them |
| Fixed, such as `anthropic-efs-ingest` | The bucket can't receive them |

With fixed names, change to a new bucket and select it under both **Safety Case and Transcript storage** and **Sealed Safety Data storage**.